**Four breakpoints, 3 and 25, and 150k tokens**

An agent that operates a computer over many turns needs its cache to keep hitting and its context to stay bounded. Four cache breakpoints address caching: one sits on the stable prefix, and three move along the trailing tool results, cleared and placed again every turn. Screenshot growth is handled by swapping older images for placeholders in batches, using `keep_n = 3` and `interval = 25`. At roughly 150k input tokens, server-side compaction summarizes the history with a custom prompt, and the client truncates its copy to match. Together these form the three-layer default that Anthropic proposed on May 13, 2026 for long-running Claude computer use agents.